Catalogs, forms and configuration items in the Rootly incident management platform are covered by a set of tools available to AI agents. For catalogs the names are `create_catalog` and `create_catalog_entity`. Forms and fields appear in `create_custom_form`, `create_custom_field`, `create_form_field`, `create_form_field_option` and `create_form_set`. Causes, dashboards and environments appear in `create_cause`, `create_dashboard` and `create_environment`. The Claude marketplace lists all ten as tools of the Rootly MCP server.